**`EACCES` when starting a background session**

`EACCES` here means Claude Code couldn't run its own binary to start the background service that hosts background sessions. Opening a session from agent view shows:

```text
Couldn't start the background service: spawn background service: EACCES: permission denied, posix_spawn '/usr/local/lib/node_modules/@anthropic-ai/claude-code/bin/claude'
```

On an npm installation, the usual cause is that `npm install -g @anthropic-ai/claude-code` was replacing the binary at that moment, whether the user ran it or the auto-updater did. Starting a session with `/background` or `claude --bg` puts the same reason inside `Couldn't reach the background service (...)`.